Now and then, a restaurant menu digitizer built on `claude-opus-5-6` stops early, and on other occasions it throws an error while parsing JSON. The developer suspects two separate bugs. Both symptoms can come from one rare event: a response that doesn't match the schema. On models later than Claude 5.5, the Claude API can flag this with the stop reason `schema_enforcement_failed`.

The Python SDK's tool runner, the beta helper that loops through tool calls for you, exits its loop at that stop reason. The exception is a turn in which your code changes the messages. When the request uses a JSON output format, the runner can raise a parse error instead of exiting that way. The digitizer should therefore inspect the final message's `stop_reason` and also be ready for a parse error.